The closing line of the example `/claude-api hillclimb` status table does two jobs for someone improving a Claude-powered app against an eval. It names the leading round along with its test score, and it states the next experiment. The example reads: "Best so far: round 1 (test 0.70). Next: combine round-1 rule with `effort=medium` and re-check latency." The round-1 rule is a when-to-search rule, and `effort=medium` was the change tried in round 2.